A mid-conversation system message (`role: "system"` in `messages`) used in a Claude Messages API agentic loop sits right after the `user` message delivering `tool_result` blocks and before Claude's next turn. There it can relay what the user typed while Claude was working, without restarting the turn. That relaying use excludes Claude Sonnet 5.5 and Claude Haiku 5.5.

```json
[
  { "role": "user", "content": "Run the test suite and fix any failures." },
  { "role": "assistant", "content": [{ "type": "tool_use", "id": "toolu_01", "name": "run_tests", "input": {} }] },
  { "role": "user", "content": [{ "type": "tool_result", "tool_use_id": "toolu_01", "content": "12 passed, 0 failed" }] },
  { "role": "system", "content": "The user sent the following message while you were working: also update the changelog before you finish." }
]
```